Halfway through a long coding session, moving to a cheaper Claude model looks like a quick saving but carries penalties. The prompt cache starts cold. Reasoning can be lost as well: if the incoming model is unable to read its predecessor's thinking blocks, it continues without them. Architectures that pass one conversation among several models pay the same price. Waiting for the next conversation to begin avoids a mid-conversation model switch.